**What to send when a catalog translator goes mute**

Museum staff run an agent on Claude Sonnet 5.6 that fetches object records, consults a glossary and saves translated labels. Partway through a collection it stops commenting, and the developer wonders what kind of message should prompt it to report again.

The comments are progress updates, the short notes Claude writes between tool calls. They are in beta and return text with `display: "updates"` plus the `thinking-display-updates-2026-08-18` header. Claude Sonnet 5.6, like the other supported models, writes fewer of them in long tool-call chains and at higher effort.

The Claude Platform example "Reminding a quiet agent to send progress updates" covers this case. Its reminder is a turn-scoped system message, meaning one scoped to a turn, that asks Claude for a progress update. The application counts the tool-calling steps that had no update and sends that reminder. Asking for updates in the system prompt is the other option.